The `ant` shell session loop, which streams and sends Claude Managed Agents (beta) events from Anthropic's command-line tool, is meant for interactive exploration and demos. Three needs fall outside its scope: reacting to `agent.tool_use` or `agent.custom_tool_use` events, reconnecting after the stream drops, and deduplicating streamed events against `events.list`. Application code with any of those requirements should be written with the SDK rather than the shell loop.